**Before adding the Morning Consult plugin to Claude, I'd like the exact tool names it exposes. How many are there, and what are they called?**

The Morning Consult plugin for Claude provides eight tools, and every name starts with the prefix `morningconsult_`:

- `morningconsult_active_tenant`
- `morningconsult_data`
- `morningconsult_datasources`
- `morningconsult_list_tenants`
- `morningconsult_query`
- `morningconsult_search_metrics`
- `morningconsult_search_questions`
- `morningconsult_set_active_tenant`

Three of the names refer to tenants: `morningconsult_active_tenant`, `morningconsult_list_tenants`, and `morningconsult_set_active_tenant`. Two are named as searches, `morningconsult_search_metrics` and `morningconsult_search_questions`. The remaining three are `morningconsult_data`, `morningconsult_datasources`, and `morningconsult_query`. All eight appear under the Tools heading on the plugin's Claude Marketplace listing.